# How to resolve spend limit increase requests on a schedule

Members of a Claude Enterprise organization can ask for a higher spend limit. The Spend Limits API, which is available to Claude Enterprise organizations only, lets a scheduled job handle these increase requests. The steps below use the Python SDK and an Enterprise Admin API key with the `read:spend_limits` and `write:spend_limits` scopes.

**1. Fetch what is waiting.**

```python
client = anthropic.Anthropic()

increase_requests = client.beta.organization.spend_limits.increase_requests.list(
    status=["pending"], limit=100
)

for increase_request in increase_requests:
    print(f"{increase_request.id}: {increase_request.status}")
```

Every pending request identifies the requester in `actor.user_id` and includes a live `spend_summary`, which holds that person's current effective `amount` and `period_to_date_spend`. You can decide from these fields without another lookup.

**2. Apply your approval policy.** One workable rule approves automatically when the member's current `amount` is under a threshold and sends larger caps to a person for review.

**3. Approve with the new cap.** The request does not contain a requested amount, so you choose the figure:

```python
increase_request = client.beta.organization.spend_limits.increase_requests.approve(
    "slir_01AbCdEfGhIjKlMnOpQrSt", amount="75000", suppress_notification=True
)
```

**4. Or deny with the same ID.** Denial goes to `POST /v1/organizations/spend_limit_increase_requests/{id}/deny`:

```python
increase_request = client.beta.organization.spend_limits.increase_requests.deny(
    "slir_01AbCdEfGhIjKlMnOpQrSt", suppress_notification=True
)
```

Both calls above set `suppress_notification` to true. Include it when your own system tells the requester about the outcome.